**`Ctrl+S` prompt stash in Claude Code background sessions**

`Ctrl+S` stashes the prompt you're writing while attached to a Claude Code background session, where attached means you have entered the session's full conversation. The stash is kept with the session. If the session's process is stopped or restarted, reopen the session and press `Ctrl+S` to bring the stashed text back. One exception applies: pasted content in the stash doesn't survive the restart.